**Who do I pitch an MCP protocol idea to first? The area I care about seems to have an interest group but no working group.**

A Model Context Protocol (MCP) idea normally goes to the working group that covers its area, either in the group's channel or at one of its meetings. Keep track of where that conversation happens, because the pull request for your Specification Enhancement Proposal (SEP), the document that proposes a protocol change, must link to the discussion.

In your case the area belongs to an interest group. That interest group can start a working group through MCP's forming-a-group process, and the working group it starts is the one that sponsors the SEP.